Patrons at a public library keep abandoning the online form for reserving a study room and phone the desk instead. Kofi, the librarian who maintains the site, suspects that the form is hard to use but cannot say where.

Usability is the second of five dimensions in the design-critique skill, found in the Design plugin of Anthropic's anthropics/knowledge-work-plugins repository. Under it, Claude is given four questions: whether the user can accomplish their goal, whether the navigation is intuitive, whether interactive elements are obvious, and whether there are unnecessary steps.

Applied to Kofi's form, those become concrete: can a patron finish a reservation, can they find their way between screens, do the time slots look clickable, and does any screen add a step that could go. Kofi can share screenshots of the form with `/design-critique` and explain that it is a reservation flow for library patrons.